Claude helps a customer support operation with coverage in two ways. It can answer customers at any hour and does not tire, whereas keeping human agents on duty continuously can be costly and challenging. It can also absorb a sudden rise in query volume at peak times, with no additional staff to hire or train. In Anthropic's customer support agent guide, both count as signs that part of support should be automated.